**How to record request bodies for a preserved-thinking investigation**

On Claude models with preserved thinking, such as Claude Fable 5.1 and Claude Haiku 5.5, the `signature` on each `thinking` block records the conversation that produced it: the top-level `system` prompt, the set of `tools`, and every earlier message. When an application edits that history between Claude API requests, the reasoning after the edit is dropped or the request fails. Finding those edits starts with a recording of real traffic.

1. **Record whole conversations.** Choose a few ordinary conversations and save every request in the order it was sent. Keep the JSON exactly as it went over the wire, including the assistant turns, whose `thinking` blocks and `signature` values must be just what the API returned.
2. **Cover the risky paths.** Where your product has them, include a conversation that runs long enough for compaction or truncation to fire, another in which a plugin or tool connects partway through, and another that was resumed from storage or after a restart.
3. **Write one file per conversation.** Use `.jsonl`, and put each request body on its own line.
4. **Stop at ten to thirty conversations.** That many is enough. The same files later become the test slice that you replay against the API to obtain its own diagnosis of each break.

Some applications have no means of saving outgoing bodies. In that case, build the capture before touching truncation, prompts or anything else. It is the first code change of the migration, since every later finding and fix is measured through it.